An IT administrator, Fatima, knows that one federation rule was set up to cover every workspace in her Anthropic organization. Her inventory script builds its picture only from the list of workspaces returned for each rule, and she wonders whether that list is the full story.

It is not. The Claude API's beta List Federation Rule Workspaces endpoint, `GET /v1/organizations/federation_rules/{federation_rule_id}/workspaces`, returns explicit per-workspace enablements only. Two kinds of rule need a separate check: rules with `applies_to_all_workspaces`, and rules with a legacy single `workspace_id`. For those, the fields must be checked on the rule itself.

Fatima changes her script to look at `applies_to_all_workspaces` and `workspace_id` on each rule alongside the endpoint's list. The endpoint call uses an OAuth access token with the `org:admin` scope, because Admin API keys are not accepted.